**The `roots` client capability in MCP**

The `roots` capability is how a Model Context Protocol (MCP) client signals that it supports Roots, the deprecated feature for exposing filesystem directories and files to servers. In protocol version `2026-07-28`, a supporting client MUST declare it in `_meta.io.modelcontextprotocol/clientCapabilities`, and it MUST do so on each request. The capability's value is an empty object:

```json
{
  "_meta": {
    "io.modelcontextprotocol/clientCapabilities": {
      "roots": {}
    }
  }
}
```